# Pull Request Comments: Shipping a Faster Claude API Configuration

A teammate opened a pull request after a measured latency search, the staged process that weighs many speed changes to a Claude API workload on an eval. The reviewer left four comments.

**"These effort and thinking settings were committed while the search was still running."** Settings under test belong in the test runner or behind a flag until a result is chosen. Revert the commit. The chosen result's changes then arrive singly, as uncommitted edits, or as one patch file each if the person who approved the work is away. Nothing is committed until that person says so.

**"The seconds quoted here come from the sweep."** The sweep of model, effort and thinking explored options, and its figures are not the ones to report. Quote the final re-run: a fresh full pass containing each of the two results, up to two configurations tied with each, and the baseline (the current setup). A full pass normally covers the whole eval less any tasks set aside. If tasks were set aside, the final re-run uses them.

**"I count two full passes for this result."** Each result and the baseline need three, including the final re-run. Check whether a pass that removed kept changes also ran this configuration, because such a pass counts for every configuration in it. If the count is still two, describe the result as provisional. The runner-up configurations may remain at one pass as long as they are marked indicative.

**"Who looks at this after deploy?"** Add a follow-up task. Once traffic has cut over, someone reads the production timing logs at the same percentile the search was judged on.